Kyle Coleman, Chief Marketing Officer at Copy.ai, described customer savings in Anthropic's case study of the go-to-market AI platform, whose content tools are powered by Claude. He said: "Some of our customers have gone from spending $15,000 to $20,000 a month on content creation with writers, freelancers, and agencies to now spending less than 20% of that." The figure applied to some customers rather than all of them.